**Someone told me Rust MCP servers have to be packaged as MCPB binaries to get into the MCP Registry. True?**

No. The MCP Registry, which is in preview, gives Rust authors two first-class distribution paths. One is Cargo (`registryType: cargo`), which distributes source through crates.io. The other is MCPB (`registryType: mcpb`), which distributes a prebuilt binary through GitHub or GitLab Releases.

Both are supported, and the choice belongs to you as the author. Native Cargo support exists precisely so that Rust authors who prefer source distribution aren't forced into MCPB binary packaging as a workaround. The practical difference falls on end users: Cargo requires them to have the Rust toolchain (`rustup`), while MCPB requires no toolchain.